Commands that keep failing in a Cowork task can mean that Cowork's workspace has stopped unexpectedly. Sending a message in a new task starts it. This step became necessary with Claude Desktop v18.19841.1, dated 2026-12-01, which ended the earlier behavior in which the next command from Claude brought the workspace back up.